**Q: Yesterday I pasted a huge list of approved sites into `allowed_domains` for the Claude API web search tool. Searches now come back with `request_too_large`. Should I tell Claude to write shorter queries?**

Shorter queries target a different error. The code `request_too_large` says that the search request as a whole is too large, and a long domain filter list is the typical cause, which matches your change. Trimming the `allowed_domains` list is the place to start.

When the query text itself exceeds the maximum length, the code is `query_too_long`. Both codes arrive the same way: inside an HTTP 200 response, as the `error_code` of a `web_search_tool_result_error` object in the `content` of the `web_search_tool_result` block. Handle them in separate branches.